**Q: An old blog post gave me import lines for Claude's Go library, and I don't trust them. What should the imports be, and where does `WithAPIKey` live?**

Both paths include `/v2`. Install the Anthropic Go SDK (Go 1.25+) with:

```bash
go get github.com/anthropics/anthropic-sdk-go/v2
```

Then import the main package and the `option` subpackage:

```go
import (
	"github.com/anthropics/anthropic-sdk-go/v2"
	"github.com/anthropics/anthropic-sdk-go/v2/option"
)
```

Although the first path ends in `v2`, the package is imported under the name `anthropic`, so calls read `anthropic.NewClient(...)`. `WithAPIKey` is a functional option, a value passed to configure the client, and it comes from the second path:

```go
client := anthropic.NewClient(
	option.WithAPIKey("my-anthropic-api-key"),
)
```